# Claude Managed Agents on Claude Platform on AWS

Claude Platform on AWS is the Anthropic-operated Claude platform reached through an AWS account. Claude Managed Agents is available on it, including agents, environments, sessions, scheduled deployments, credential vaults, memory stores, webhooks, multiagent orchestration, and self-hosted sandboxes. Sessions and self-hosted workers differ from first-party Claude Managed Agents in three ways.

## How long a session can run unattended

A session is autonomous while it runs without receiving user events. On Claude Platform on AWS, that state can last up to 6 hours. Past that point the session requires reauthentication before it continues. Sending any user-role event to the session reauthenticates it.

## Which sessions can attach memory stores

Memory store support depends on the type of environment that the session runs in:

| Environment | Claude Platform on AWS | First-party Claude Managed Agents |
| --- | --- | --- |
| Cloud | Can attach memory stores | Can attach memory stores |
| Self-hosted | Cannot attach memory stores | Can attach memory stores |

A session on a self-hosted environment that includes a memory store is rejected at creation on Claude Platform on AWS, so the problem shows up before the session starts.

## How a self-hosted worker authenticates

A worker on a self-hosted environment has two credential options on Claude Platform on AWS. It can use AWS IAM with SigV4 request signing, or it can use an API key generated in the AWS Console. It does not use an environment key, and environment keys generated in the Claude Console don't work with the Claude Platform on AWS endpoint.

Two of these three differences concern self-hosted environments only. A team that runs its sessions on cloud environments still needs to plan for the 6-hour limit.